**Getting a deleted plugin off users' machines**

An operator who drops a plugin from a Claude Code marketplace may want the installed copies uninstalled too. The switch for that belongs at the top level of the catalog, `marketplace.json`, not inside a plugin entry:

```json
"forceRemoveDeletedPlugins": true
```

The uninstall doesn't reach everyone. From Claude Code v2.1.348 onward, a user keeps the removed plugin if their marketplace source is of type `github` or `git` and its `path` field holds anything besides `.claude-plugin/marketplace.json`. For those users the copy remains even with `forceRemoveDeletedPlugins` turned on.